**Which Claude models work with `browser_toolset_20260801`? We're still on claude-opus-4-8.**

Your model is supported. `browser_toolset_20260801` is the browser use tool on Claude Platform, which lets Claude navigate, read, and interact with webpages in a browser that your application runs. It supports these models:

- Fable: `claude-fable-5-2`, `claude-fable-5-1`, `claude-fable-5`
- Mythos: `claude-mythos-5-2`, `claude-mythos-5-1`, `claude-mythos-5`
- Opus: `claude-opus-5-6`, `claude-opus-5-5`, `claude-opus-5`, `claude-opus-4-8`
- Sonnet: `claude-sonnet-5-6`, `claude-sonnet-5-5`, `claude-sonnet-5`
- Haiku: `claude-haiku-5-5`

That makes 14 model IDs. `claude-opus-4-8` is the only version 4 model on the list, and `claude-haiku-5-5` is the only Haiku model. Pass one of these IDs as `model` in the Messages API request that declares the toolset.